Imagine a Claude-powered support agent that answers product questions well and now also has to retrieve order details. Does the new function call for another layer in the application architecture? A less exhaustive experiment should be considered first, to see whether the needed functionality can be reached without the extra layer. The experiment is to add more tools to the chatbot's prompt, and those tools can include prompt chains.